**Matching on-screen text to a known refusal**

Text shown after a blocked attestation save in claude.ai may be phrased differently, or appear in another language, so match it by meaning and timing. If it says the page no longer shows a comment for your organization, it is one of the Security posture page's two comment messages. If it says a comment couldn't be loaded, it is the other. A message that says neither may come from a different cause, since the page refuses saves for further reasons too.